**`client.beta.models`** in the Anthropic TypeScript SDK holds two beta methods for reading model information. `retrieve` takes a model ID as its first argument, calls GET /v1/models/{model_id} and returns a `BetaModelInfo`. `list` takes only a parameters object, calls GET /v1/models and returns a `BetaModelInfosPage`. In both signatures, `{ ...params }` stands for the request parameters.

```ts
client.beta.models.retrieve(modelID, { ...params }) // -> BetaModelInfo
client.beta.models.list({ ...params })              // -> BetaModelInfosPage
```